A physician finishes an office visit unsure of the cause of a patient's joint pain and writes "suspected" before a possible diagnosis. The note also mentions an old illness that was not treated today. Her practice manager asks what can go on the claim. The `icd10-cm-skill`, part of Anthropic's Claude for Healthcare plugin, leaves both items off. It says uncertain diagnoses, worded as "probable", "suspected" or "rule out", are never coded in outpatient coding, and the presenting symptom is coded instead. Here that means joint pain (M25.5xx, carried to its full billable length). Conditions mentioned only as history and not treated at the visit also stay off. The reasoning follows the skill's broader rule that a claim reflects the encounter rather than the patient's chart.